Distinctive, high-quality user interfaces in place of generic AI aesthetics are the value that the claude-automation-recommender skills reference, in the claude-code-setup plugin, claims for one official Claude Code skill. That reference lists the skill as best for creating polished UI components. The skill is called frontend-design, and the official plugin that carries it has the same name, frontend-design.